Regex support for `pattern` in Claude structured outputs covers four groups of features:

* Matching: full (`^...$`) or partial
* Quantifiers: `*`, `+`, `?`, and simple `{n,m}` cases
* Character classes: `[]`, `.`, `\d`, `\w`, `\s`
* Groups: `(...)`

Simple patterns work well, whereas complex ones might result in 400 errors. JSON outputs and strict tools share this support, and some rules differ on Claude 5.5 and earlier models.

```json
{ "type": "string", "pattern": "^[A-Z]{2,3}-\\d+$" }
```